`generateToolResponse()` hands back the cached tool response held by the TypeScript SDK's tool runner, the beta helper that executes tools for the Claude API. Since you receive the same message the runner will send, mutating it is all that an edit requires. The runner then appends the assistant message and the mutated response by itself, and a `pushMessages` call is unnecessary.

```typescript
const toolResultMessage = await runner.generateToolResponse();
if (toolResultMessage && typeof toolResultMessage.content !== "string") {
  for (const block of toolResultMessage.content) {
    if (block.type === "tool_result") {
      block.cache_control = { type: "ephemeral" };
    }
  }
}
// nothing to push: the runner appends the mutated response
```